Someone who needs the `org:admin` scope when signing in through the Anthropic CLI has a dedicated flag for asking for it. Since the 1.39.0 release of 2026-10-07, the `ant` login command has accepted `--admin` for that purpose, and the full command line reads as follows.

```
ant auth login --admin
```